**Comparing Claude Code with Copilot and Cursor**

*We're trialing Claude Code alongside Copilot and Cursor. Is there a way to get Claude Code's numbers out programmatically, or am I stuck screenshotting a dashboard?*

No screenshots are needed. Comparing AI coding tools is one of the common uses of the Claude Code Analytics API: you export its metrics and set them against other tools such as Copilot and Cursor. This Admin API endpoint, `/v1/organizations/usage_report/claude_code`, returns daily aggregated records for Claude Code usage on the Claude API.

Useful fields for a comparison include `lines_of_code.added`, `commits_by_claude_code`, `pull_requests_by_claude_code`, the accepted and rejected counts for each tool under `tool_actions`, and `estimated_cost.amount`, which is in cents USD. A user can have several records for one day, so sum them to get daily totals before comparing.